Sofia is designing a helper for the Anthropic TypeScript SDK and faces two choices. The helper sends requests to the API, and she could export it as a standalone function. It also exposes a list that its documentation calls read-only, and the easy route is to return the list it uses internally.

The library design rules in CLAUDE.md, the contributor guide of the anthropic-sdk-typescript repository, settle both. A helper, meaning hand-written public code built on the generated client, hangs off the resource it belongs to when it makes requests. Sofia's helper therefore goes on its resource. The second rule says that something presented as immutable can't be changed by the caller, and that code must not hand out a reference that lets the caller change it. Returning the internal list would break that rule if callers could then modify it.